A greenhouse-automation developer inherits three agents and no notes. One was clicked together in the AWS web interface, and two came from scripts that never specified approval behavior. Guessing which of them will pause for a person seems risky.

Claude Managed Agents on Amazon Bedrock (beta) reports the answer. The permission policy, which decides whether a toolset's calls need approval, appears in each toolset's `default_config.permission_policy` in the response when you create or update the agent. The path is `defaultConfig.permissionPolicy` in Java and PHP, and `DefaultConfig.PermissionPolicy` in C# and Go.

The check matters because an unset policy on the agent toolset or an MCP toolset becomes `auto`, or `always_ask` where `auto` isn't available. The Amazon Bedrock console sets its own values, so read back the agent created there too. In Python, agents are at `client.beta.agents`.